**Controlling what self-hosted Claude Code sessions report**

Session child processes in a Claude Code self-hosted environment (Team and Enterprise plans, public beta) send operational telemetry to Anthropic until the operator turns it off. Doing so takes the same controls that Claude Code uses generally, placed in the environment of the runner, the process that executes cloud sessions on your hosts. Those controls are four environment variables: `DISABLE_TELEMETRY`, `DO_NOT_TRACK`, `DISABLE_ERROR_REPORTING`, and `CLAUDE_CODE_DISABLE_NONESSENTIAL_TRAFFIC`.